Does a file need to go through the Files API to be encrypted with an organization's own key on Claude Platform? It doesn't. An attachment sent inline with a request gets the same treatment as an uploaded one, and so do message content and the configuration for MCP and tools. The feature responsible is customer-managed encryption keys, or CMEK. A team on Claude Enterprise should consult that product's own CMEK coverage, which is documented apart from Claude Platform's.